Hana tests web forms and uses Claude Code at the office every day. Prompts, sign-in and edits all work, yet Claude Code can't connect to the Claude in Chrome extension. Her company has IP allowlisting enabled for Claude, which restricts access to approved addresses.

The extension's WebSocket bridge runs over `bridge.claudeusercontent.com`. Anthropic checks connections to that host against the organization's IP allowlist, using the address they arrive from. If the company proxy sends this host's traffic out through an address that isn't on the allowlist, Claude Code can't connect to the extension even though everything else works, which matches Hana's symptom.

She asks the network team which outgoing address the proxy uses for `bridge.claudeusercontent.com`. The fix is to route the host through the same proxy egress as `claude.ai` and `api.anthropic.com`.